**Q: I figured `parent_organization_member_updated` in the Claude Compliance API only covers edits to existing admins, so I've been hunting for a separate event for brand-new ones. Where is it?**

New grants are in the event you already have. In `GET /v1/compliance/activities`, `parent_organization_member_updated` records that a parent-organization admin role was either granted or changed for a user. The `action` field separates the cases: `added` means the user was newly granted the role, `role_changed` means an existing role was changed, and `unspecified` is the third possible value. The `role` field shows the role the user now holds on the parent organization, and `user_id` identifies that user. Removals are recorded under a different type, `parent_organization_member_removed`.